One bill, from Google Cloud, carries the Claude charges when a company calls the Claude API through its Google Cloud project under Anthropic's management. Nothing separate arrives from Anthropic. Usage also counts toward a Google Cloud spend commitment, where one exists, exactly as other Marketplace purchases count toward it. Both points follow from the billing channel: Claude Models on Google Cloud (Anthropic managed) is billed through Google Cloud Marketplace.